**Two results for the same call back to back?**

*My last message holds a progress update ("120 of 228 tests done"), and Claude hasn't responded to it. Now I have to stop the job. Do I put the `failed` block after the update? Async tools, Claude Messages API.*

No, replace it. When no response from Claude follows the call's last result in `messages`, the `failed` result takes that result's place instead of becoming a second one.

A progress update is a `tool_result` with `status: "running"` that carries partial output, and replacing it removes that output. Copy the output into the new result, or it's lost:

```json
{
  "type": "tool_result",
  "tool_use_id": "toolu_01",
  "content": "Job 12: 120 of 228 tests done. This tool call was stopped before it finished. Its outcome is unknown.",
  "status": "failed"
}
```

If a response from Claude does follow the last result, add the `failed` result normally.